**Frequently asked questions about `ant auth login`**

*What does the command do?* `ant` is the command-line tool for Claude Platform, and `ant auth login` is its interactive sign-in. The command starts an OAuth flow in your browser against the Claude Console, and the CLI saves the credentials it receives under `$ANTHROPIC_CONFIG_DIR`. That directory has a default location that depends on the operating system.

*Can I sign in on a machine that has no browser?* Yes. Add `--no-browser`, and the CLI prints the authorize URL. The authorization returns a code, which you paste back into the terminal.

```bash
ant auth login --no-browser
```

*Why does the browser ask me to choose a workspace?* The CLI stores every sign-in under a profile, and the first sign-in under a profile includes a workspace choice. Members of more than one Claude Console organization choose the organization before the workspace. The token that comes back is scoped to the chosen workspace, so resources that belong to other workspaces are not visible to the CLI.

*Can I skip the workspace picker?* Pass the workspace ID on the command line:

```bash
ant auth login --workspace-id wrkspc_01...
```

*Should my CI pipeline sign in this way?* No. Interactive sign-in is meant for local development and for scripts on your own machine. CI jobs, servers and containers are non-interactive workloads, and they should use Workload Identity Federation.

*What else can the CLI authenticate with?* Besides interactive sign-in and Workload Identity Federation, `ant` supports API keys and named profiles.